**Q: Filling in our on-call runbook for Claude on `bedrock-mantle`. Two blanks are left: "data handling governed by" and "escalate to". What goes there?**

Both blanks point to AWS. For Claude in Amazon Bedrock, data handling is governed by Amazon Bedrock, and the reference to link is AWS's "Data protection in Amazon Bedrock" page at https://docs.aws.amazon.com/bedrock/latest/userguide/data-protection.html.

For escalation, write AWS Support or your AWS account team. Add a line telling the on-call engineer what to include in the support request: your AWS account ID, and the `request-id` from every failed API response being reported. Saving the `request-id` when a call fails means it is on hand when someone opens the request.